An executive sponsor reading a contract summary has two questions, "Is this going to embarrass us, is legal a blocker," and skips the details. Security/IT readers look only at data handling, subprocessors, SOC 2 and where data lives. For finance, governing law is beside the point; total cost of ownership, renewal price risk and off-balance-sheet commitments are what count. These reader profiles are the view taken by the audience table in stakeholder-summary, a skill in the commercial-legal plugin of Anthropic's claude-for-legal GitHub repository.